# Worked Example: One Week as a Claude Code Champion

Priya is the engineer who promotes Claude Code on her team, a role known as the champion. The role has three parts (sharing what she discovers, being the person people ask, and growing the circle of active users), and it is meant to multiply her existing work rather than add a support responsibility. Here is how her week fits the time budget in the Claude Code champion kit.

**Posting wins and prompts: about 15 minutes.** A few times during the week, something works well. Each time, Priya takes a screenshot on the spot and adds one or two sentences. She does not turn any of these into a formal write-up.

**Answering questions in the shared channel: about 20 minutes.** On Tuesday a teammate asks how she approached a refactor, and she answers in public. The same question arrives from someone else on Thursday, so she links to Tuesday's reply instead of writing it again.

**Hosting the weekly show-and-tell thread: about 5 minutes.** Priya writes the opening prompt and stops there. Her teammates supply the content.

**Optional pairing or walkthroughs: 0–30 minutes.** Two colleagues ask for a session. Priya offers both of them the Quickstart link before looking at calendars. One gets going with the link alone. The other remains genuinely blocked, so she schedules a 25-minute walkthrough, since pairing is reserved for that situation.

Her total for the week is about 65 minutes: 15 + 20 + 5 + 25. In a week with no pairing, the three regular activities add up to about 40 minutes. Either way the work fits inside a normal working week, an expectation that is worth agreeing on with her lead.